A marketing manager at a footwear brand has a weekly meeting in an hour. Results moved since last week, his director will ask why, and he does not write database queries. He is also tired of jumping between reporting screens to line up one channel against another.

According to its listing in the Claude marketplace, the Triple Whale plugin for Claude covers these jobs. The listing says users can pull KPIs (key performance indicators), compare channels, break down performance, and understand what changed and what is driving results. It says all of this happens without writing SQL, the query language for databases, and without switching dashboards.

The method is conversational. With Claude connected to Triple Whale through the plugin, he asks in plain language for the KPIs, then for a comparison of channels, then for what changed and what drove it.